The Claude desktop app is where Claude Cowork should be used whenever the work involves files on the user's computer. Cowork, which completes multi-step tasks across files and connected tools, can also be opened at claude.ai, but choosing a folder on the computer as the working location is done in the desktop app. There Cowork reads the folder's contents and saves new files beside them.